**AWS SigV4 on Archive Session Thread (Claude Platform on AWS)**

AWS SigV4 request signing authenticates the Claude Platform on AWS example of Archive Session Thread, the Managed Agents beta endpoint for archiving a session's thread. No bearer API key is sent. The signing service name is `aws-external-anthropic`, the access key ID and secret go to `--user`, and the session token goes in `x-amz-security-token`. The `anthropic-workspace-id` header names the workspace.

```bash
--aws-sigv4 "aws:amz:$AWS_REGION:aws-external-anthropic" \
--user "$AWS_ACCESS_KEY_ID:$AWS_SECRET_ACCESS_KEY" \
-H "x-amz-security-token: $AWS_SESSION_TOKEN" \
-H "anthropic-workspace-id: $ANTHROPIC_AWS_WORKSPACE_ID"
```